Priya manages platform access at a logistics company. Every Monday a few engineers are assigned to a new project, and she has been granting each one access to that project's Workspace one at a time. She wants her onboarding script to do this step for her.

The Claude API has an endpoint for exactly this: Create Workspace Member, found among the beta organization endpoints. It adds an existing user to a Workspace as a member and gives that member the role you specify. Her script calls it with the POST method at this path:

```
POST /v1/organizations/workspaces/{workspace_id}/members
```

For each new engineer, the script fills in the Workspace's ID in the path and sends the user's ID and the chosen role in the JSON body. A successful call returns the new member record with HTTP status 200.